Create Invite, the Claude API's beta organization endpoint at `POST /v1/organizations/invites`, can be called with curl. The command below invites `user@example.com` with the `user` role. It sends a JSON body, sets `anthropic-version` to `2026-10-21`, and passes the key stored in the `ANTHROPIC_API_KEY` environment variable as a bearer token in the `Authorization` header.

```bash
curl https://api.anthropic.com/v1/organizations/invites \
    -H 'Content-Type: application/json' \
    -H 'anthropic-version: 2026-10-21' \
    -H "Authorization: Bearer $ANTHROPIC_API_KEY" \
    -d '{
          "email": "user@example.com",
          "role": "user"
        }'
```